A `.with_raw_response` call, which returns the raw HTTP response in the Anthropic Python SDK, comes back with the full body already read. The reading happens as part of making the request. One case differs: a method that streams its result, for example a call that passes `stream=True`, does not have its body read up front. `.with_streaming_response` is the property to pick when the timing of the read should be yours.